One entry among the exceptions for Anthropic's Google Cloud platform is ruled out completely, with no beta and no subset of models that has it. Claude Models on Google Cloud (Anthropic managed) generally follows the first-party Claude API, and its other exceptions are conditional, partial, beta or unverified: self-hosted sandboxes are in beta, for instance, and fast mode depends on the model. The unsupported feature is MCP tunnels.